`Vendor`, imported from `allotropy.parser_factory`, enumerates the vendors that the allotropy library supports. Anthropic's instrument-data-to-allotrope skill, which belongs to the bio-research plugin, prints them with a short loop:

```python
from allotropy.parser_factory import Vendor

# List all supported vendors
for v in Vendor:
    print(f"{v.name}")
```

The skill names five common values: `AGILENT_TAPESTATION_ANALYSIS` (for TapeStation XML), `BECKMAN_VI_CELL_BLU`, `THERMO_FISHER_NANODROP_EIGHT`, `MOLDEV_SOFTMAX_PRO` and `APPBIO_QUANTSTUDIO`. It notes that there are many more.